Lab instruments take minutes to finish a run, so a chemistry workflow app adopted async tools on the Claude API and added the wait tool, `wait_20261101`. To save prompt space, the developer set `defer_loading: true` on it, as she had on the app's other seldom-used tools. The request came back with a 400 error.

The wait tool is an exception among tools. Of the optional tool definition properties, it accepts only `cache_control`, which sets a prompt-cache breakpoint at the definition:

```json
"cache_control": { "type": "ephemeral" }
```

The API returns a 400 error when the wait tool carries any of the other five: `strict`, `defer_loading`, `allowed_callers`, `input_examples` or `eager_input_streaming`. Removing `defer_loading` from the wait tool resolves this error, and the custom instrument tools can stay deferred.